The **Tasks** tab in Claude Duet shows what it is working on and highlights the tasks that need your input. This keeps the main thread quieter, since Claude Duet posts there when a task is done or needs a decision from you. It may suggest that a task looks finished, but only you can mark a task as completed. Claude Duet is a research preview of Claude, available by invitation on Pro, Max, and Ultra plans.